**Cache works in quick tests, fails in my scheduled job**

*Claude API. Back-to-back calls show cache reads. The job that runs every 15 minutes shows none, and neither does a tiny prompt I tried.*

You have probably hit two separate conditions of prompt caching.

The first is the cache lifetime, which is 5 minutes by default. Calls must fall inside that window to get a hit, and a 15-minute gap doesn't. A 1-hour duration is available at additional cost by adding `"ttl": "1h"` to `cache_control`.

The second is size. You need to cache at least a minimum number of tokens, and that minimum depends on your model and platform. Confirm that the short prompt reaches the threshold for the model and platform you are using.